**Sending `user.interrupt` to the primary thread from Python**

`user.interrupt` reaches the primary thread of a Claude Managed Agents (beta) session when it has no `session_thread_id` or has that thread's ID. The field is `sessionThreadId` in Java, `sessionThreadID` in PHP, and `SessionThreadID` in C# and Go.

```python
client.beta.sessions.events.send(
    session_id,
    events=[{"type": "user.interrupt"}],
)
```

This stops the agent's turn and ends no workflow run (an execution of an agent-written workflow). Runs might pause or keep running, and their events might not show which. A run that ends later still sends `workflow_run.status_ended`.